**I assumed every edit to a Claude Tag Bundle credential logs `ccr_agent_proxy_credential_updated`. I changed `path_prefixes` and got none. How come?**

A change to `path_prefixes` alone records only `ccr_agent_proxy_rule_updated` in the Activity Feed. A proxy rule can be the hosts and paths that get a Bundle credential, so watch that rule event for path edits.

The credential update event lists its changes in `updated_fields`. There, `display_name` appears as `display_name`, `auth` appears as `auth`, and `allowed_hosts` is renamed to `host_constraint`. A filter that searches for `allowed_hosts` would miss host changes, so use `host_constraint`. Changing hosts records both a credential event and a rule event. The Claude Tag API is in beta and only Claude Enterprise organizations can use it.